**A button on our connector's interactive page in Claude Desktop fails when clicked. The tool behind it is switched on in the policy, so why doesn't it run?**

Check whether that tool has the **Widget tool** badge. Those interactive pages are widgets, and in Claude for Government a widget can use only two kinds of tools: an unlisted tool, or a tool that shows the badge and is switched on. It uses both without asking the member. A widget can't use any other listed tool, so a button that needs a switched-on tool without the badge fails.

To let widgets use that tool, remove its row from the connector's **Tool policy**. Doing so also removes your rule for the tool.